**Q: Is the monthly Claude API credit amount on a Team plan locked in at whatever we had when we signed up?**

No. The Claude Team plan pools the monthly Claude API credits for all seats into one balance, and that pool tracks your seat count. Each time credits are deposited, the amount is worked out again from the seats on the plan at that time. If you add a seat today, the larger amount appears with the next cycle's deposit. For instance, a team receiving $260 a month that adds a Premium seat gets $360 in the following cycle. The pooled balance is capped at $500 a month regardless of how many seats the plan has.